**Sending a gateway token as a Bearer token from the Claude Office add-ins**

By default, Claude for M365 puts the authorization token for an organization's LLM gateway in the `x-api-key` request header. A gateway that expects the token as `Authorization: Bearer` is supported as well, because the add-in can send it in either header. An IT team makes the change in the add-in manifest by giving the value `authorization` to the `gateway_auth_header` setting:

```
gateway_auth_header: authorization
```